"Output blocked by content filtering policy" is the text of an error that users of Anthropic's products can receive. The Claude Help Center explains why it occurs in an article titled "Why am I receiving an 'Output blocked by content filtering policy' error?". That article belongs to the "Privacy and legal" collection at support.claude.com.